# Briefing: EU AI Act implementation as of May 2026

**Origin.** This briefing reports what the AI Governance Currency Watch says about the EU AI Act. The Currency Watch is the file `references/currency-watch.md` in the AI Governance plugin (`ai-governance-legal`) of Anthropic's anthropics/claude-for-legal repository. Last verified on 2026-05-10, it collects the areas of AI law most likely to have moved, on the view that the law changes faster than model training data. It says to confirm any effective date, threshold or obligation against a current source before relying on it.

**The Digital Omnibus.** According to the file, a provisional agreement reached on May 7, 2026 did four things:

1. It moved the national sandbox deadline to August 2, 2027.
2. It cut the transparency grace period to 3 months, with a new deadline of December 2, 2026.
3. It added a prohibition on AI-generated NCII/CSAM.
4. It settled the high-risk deferrals.

**What was still open.** The agreement was provisional, and the final text was awaiting formal adoption by the Council and Parliament. The entry carries the flag `[verify adoption status]`.

**Implementing acts.** For the latest Commission implementing regulations on conformity assessment, standards and the AI Office, the file sends readers to EUR-Lex.

**National transposition.** Germany, France, the Netherlands and Ireland were the most active countries as of May 2026, by the file's account. It points to national DPA sites for checking this area.